Planning a Claude cost search sometimes includes one eval run whose aim is to show the quality ceiling and not to find savings. It can use the grid's top-right cell, where the grid lays out model tiers against effort levels, or it can use the above-grid frontier tier at low effort. The plan should label it as a reference outside the cost walk, and a team short on budget may leave it out. This optional run is the declared quality probe.